Phase 5, "Idea Refinement and Output," follows the intuition pump prompts, trap review and literature review in the scientific-problem-selection skill of Anthropic's Bio-Research plugin. The skill tells Claude to help the user with four steps. First, crystallize the idea: the biological question, the technical approach and what is novel. Second, articulate fixed versus floating parameters, meaning what must remain constant and what can flex if obstacles arise. Third, identify key assumptions, separating biology from technology capabilities. Fourth, sketch alternative paths, including a Plan B and whether the project can be designed to succeed regardless of outcome.